**What does a failing `local proxy` check mean for my MCP tunnel?**

*Our Claude Enterprise MCP tunnel client won't connect. I ran its `doctor` diagnostic and the check named `local proxy` fails. What next? We're on Docker Compose, if that matters.*

Start with the proxy's own logs. Find the error there and look it up among the MCP tunnel proxy errors; that step is the same on Helm and Docker Compose.

Your deployment method does matter, since Docker Compose has one extra thing to verify. Open `config/tunnel-client.yaml` in the install's deployment directory and make sure `proxy.url` is set to exactly `http://mcp-proxy:8080`. Correct it if it holds a different host or port.